Claude Enterprise Owners and Primary Owners hold three controls over connectors, the links that let Claude access other applications. The first is which connectors are added to the organization. The second is per-group scoping, which sets the groups that get each connector. The third is access depth, either read-only or read-write, and it applies where a connector offers that choice. All three sit within the organization gate and role gate, the two gates these roles set.